The beta parameter named `fallbacks` gives a Claude Fable 5.2 (`claude-fable-5-2`) request a second chance after a policy decline. When the model declines, the Claude API re-runs the identical request on the fallback model, and this happens server-side inside the original call. Nothing of the kind occurs unless the request includes the parameter, since the feature is opt-in and a refused request without it simply stops. Anthropic recommends including `fallbacks` by default in `claude-fable-5-2` code. The Batches API rejects it, it is unavailable on Amazon Bedrock, Vertex AI and Microsoft Foundry, and the docs don't list it for Claude Platform on AWS.